# Evals as Quality Assurance for a Coding Agent

Traditional software delivery uses stage-gate QA, a checkpoint that work must clear before it moves on. Claude Academy's AI-native SDLC playbook gives that role to evals when the work is done by an agent such as Claude Code. An eval suite runs whenever the agent's configuration changes. After a new model is swapped in or a prompt is rewritten, the suite reports whether the agent still does the work to the same standard. Running on every change is the continuous form of the practice. Some teams, depending on their use case, may prefer to run the evals offline on a set cadence.

The raw material is real work. A platform engineer gathers 20 to 50 tasks from recent history, each paired with its expected or accepted outcome. Every task becomes one eval, made of a prompt and the checks that define an acceptable result: tests pass, lint is clean, behavior is unchanged, policy is followed.

That first collection is a starting point, because the suite is meant to stay live. As models improve, cases that once separated good runs from bad ones stop discriminating, and new cases drawn from ongoing monitoring have to be added. Production incidents also feed the suite. Each incident gets an eval, the team that owned the incident writes it, and it remains in the suite as a regression test.

Three measurements show whether the practice works. Two are leading indicators: the pass rate over time, which the suite reports on every run, and the time a production incident takes to become a permanent eval. The lagging indicator compares regressions caught in CI with regressions found in production, using data from the incident tracker.